**Q: What does the request look like when the social-content-engine skill in Anthropic's Small Business plugin puts a post into HubSpot, and is it batched?**

It is one call for each row of the content calendar:

```
POST /marketing/v3/social/posts
{
  "campaignId": "<campaign_id>",
  "channelId":  "<hubspot_channel_id>",
  "content": {
    "body": "<approved caption text>"
  },
  "scheduledAt": "2026-06-03T10:00:00Z",
  "attachments": [
    {
      "url": "<canva_export_png_url>"
    }
  ],
  "status": "SCHEDULED"
}
```

The social-content-engine skill sends `campaignId` from the campaign it created, `channelId` for the social account, and `content.body` for the caption text, which has a maximum of 2,000 characters. `scheduledAt` sets the send time, and `attachments[].url` must be a public URL; a Canva export URL works. The `status` field is always `"SCHEDULED"` and never `"PUBLISHED"`.